**Briefing: Notion, and the speed and cost case for prompt caching**

**Customer.** Anthropic's announcement of prompt caching, the feature that caches frequently used context between API calls to Claude, reported that Notion was adding it to Claude-powered features of Notion AI, the company's AI assistant. Co-founder Simon Last said Notion was excited to use it to make Notion AI "faster and cheaper, all while maintaining state-of-the-art quality."

**Speed and savings.** The announcement also gave results by use case, which were not attributed to Notion. For a 10-turn conversation with a long system prompt, time to first token (the wait before a response starts) fell 75%, from about 10s to about 2.5s, and cost fell 53%. For many-shot prompting, where a prompt carries many examples, a 10,000-token prompt started responding in 1.1s instead of 1.6s (-31%) at 86% lower cost.

**Price range.** Claude 3 Opus and Claude 3 Haiku, each with a 200K context window, sat at the high and low ends of the announcement's price list. Per million tokens (MTok), Claude 3 Opus cost $15 for input, $18.75 for a cache write, $1.50 for a cache read and $75 for output. Claude 3 Haiku cost $0.25 for input, $0.30 for a cache write, $0.03 for a cache read and $1.25 for output.

**Availability.** According to Anthropic's update of December 17, 2024, prompt caching had become Generally Available on the Anthropic API, and was offered in preview in Amazon Bedrock and on Google Cloud's Vertex AI.